**We route calls through LiteLLM, and our frontend sits idle until text arrives. Is that a concern for the Claude Opus 5.6 upgrade?**

Your setup matches two of the three cases that call for showing progress and avoiding timeouts. The step applies if you stream summaries, if you use LiteLLM, or if your client waits for text. Any one of them is enough.

It is part of the migration to Claude Opus 5.6 from Claude Opus 5.5, 5, 4.8, 4.7, 4.6, 4.5, or 4.1, Claude Sonnet 5.5, or Claude Sonnet 5. Try the changes in a development environment before you switch production traffic.